# Design note: porting a data-fetching tool from Python to TypeScript in the Claude Agent SDK

A custom tool that calls an HTTP API is moving from the Python Claude Agent SDK (`@tool` with `httpx`) to the TypeScript one (`tool()` with `fetch`). Three things change.

**The error flag is spelled differently.** A handler that catches a failure marks its result with `"is_error": True` in Python and `isError: true` in TypeScript. In both languages the flag identifies a failed call rather than odd data, and Claude reads the message the developer composed, which can include details such as the request that failed or an alternative to try.

**The status check and the catch-all take new forms.** The Python handler tests for a non-200 status and relies on `try/except` for network errors and invalid JSON:

```python
if response.status_code != 200:
    return {"content": [{"type": "text", "text": f"API error: {response.status_code} {response.reason_phrase}"}], "is_error": True}

# inside: except Exception as e:
return {"content": [{"type": "text", "text": f"Failed to fetch data: {str(e)}"}], "is_error": True}
```

The TypeScript handler tests `response.ok` and uses `try/catch` for the same two failures:

```typescript
if (!response.ok) {
  return { content: [{ type: "text", text: `API error: ${response.status} ${response.statusText}` }], isError: true };
}

// inside: catch (error)
return {
  content: [{ type: "text", text: `Failed to fetch data: ${error instanceof Error ? error.message : String(error)}` }],
  isError: true
};
```

**Resource links are collected from another place.** If the tool returns `resource_link` blocks, the Python application found them in the tool result's text blocks, which is where they appear for an `@tool` handler. After the port, the TypeScript application should read the `resourceLinks` array in the user message's `tool_use_result` field.